**When should a Claude API cost review involve reading source code, and when are the usage reports enough?**

Plan on reading the request-building code either way, because the cost levers that pay off depend on how the application builds its requests. The code plays one of two roles.

It is the substitute when Usage and Cost Analytics API reports are out of reach, either because you hold no credential for them or because the traffic runs on a cloud platform that the reports don't cover. The profile is then an estimate built from the code.

It is the supplement when you do have the reports. They measure tokens and spend, but no usage report shows structural facts such as a manual inlined into every request or tool results that accumulate across an agent loop.